Someone who keeps data in a BlueConic CDP and wants to look through it with Claude needs a link between the two. That link takes the form of a set of MCP tools, generated dynamically, through which Claude can explore the tenant's data. The Claude marketplace lists the plugin that provides this connection under the name BlueConic, at claude.com/marketplace/plugins/blueconic, with an "Add to Claude" link.